`configs/redis.js` is the Redis setup file in the Zoom plugin's S2S (Server-to-Server) OAuth with Redis example. It builds a client from the `REDIS_URL` environment variable, falling back to a placeholder address on port 6379, logs the `error` and `connect` events, and exports the client for other files to use.

```javascript
// configs/redis.js
const redis = require('redis');

const client = redis.createClient({
  url: process.env.REDIS_URL || 'redis://YOUR_REDIS_HOST:6379'
});

client.on('error', (err) => console.error('Redis error:', err));
client.on('connect', () => console.log('Connected to Redis'));

module.exports = client;
```